# Decision guide: stopping a morning digest widget in Claude for iOS

When you ask Claude for a custom iPhone or iPad widget with content like a morning digest, Claude sets up a scheduled task to produce it. Custom widgets are in beta on Pro, Max, and Ultra plans. Every run of the task counts toward your usage limits, and beyond those limits it uses usage credits if you have them on. Pick the action that matches your goal.

| Goal | Action | Watch for |
|---|---|---|
| Stop the task | Ask Claude, or delete the task under Scheduled | Removing the widget from the Home Screen, signing out, or deleting the app may leave it running |
| Get rid of widget and task | Open the widget in Artifacts, tap "···," tap "Delete" | A task in a project, or one you made yourself, is not stopped |
| Stop spending credits | Turn off usage credits in Settings > Usage, or delete the widget and check Scheduled for its task | Auto-reload, if you turned it on, can buy more credits |

With credits on, spending past the limit covers new widgets, changes, answers, and safety checks, and it can occur while the app is closed.

During deletion, an alert that names a scheduled task means the task and its past runs go too, and chats from those runs can be deleted. Deleting the artifact somewhere else calls for a second step: delete its task under Scheduled.

A plan change is not a dependable way to stop the task. On a plan without widgets, the widget reads "This widget isn't available for this account" the next time you open the Claude app. The task is saved without running only when the new plan lacks scheduled tasks. Otherwise, delete it under Scheduled.